**Q: Our admin mentioned switching to our own encryption key for Claude. Does that mean absolutely everything gets encrypted with it? I'm curious whether my conversations and uploads count.**

A customer-managed encryption key (CMEK), which is a key your organization provisions in its own cloud key service, is used by Anthropic to encrypt certain data in Claude. Your team's chats, projects, and files are examples of that data, so conversations and files are among the covered kinds.

"Everything" overstates it, because CMEK applies to certain data. Those three items are also examples and not a complete inventory. The full details of what is encrypted are on the "Customer-managed encryption keys" page in the Claude API Docs. The feature is for eligible organizations on Enterprise plans and the Claude Platform.